**If I switch from bedrock-runtime to the other Bedrock offering, do the image limits for Claude loosen up?**

Not for Messages API calls. Amazon Bedrock and Amazon Bedrock (bedrock-runtime) apply the same three vision restrictions there: images must be base64-encoded, each encoded image is limited to 5 MB, and the total request size is lower.

The switch changes which APIs are listed. Amazon Bedrock lists vision in Claude Managed Agents as well, with base64 sources only, whereas Amazon Bedrock (bedrock-runtime) lists just the Messages API. Moving therefore makes sense if you want images in Managed Agents, but it won't let you send larger images through the Messages API or reference images by URL or Files API `file_id`.